**Getting a PDF's bytes before calling Claude on Amazon Bedrock**

A message that carries a PDF to Claude on Amazon Bedrock includes the file's bytes, so the PDF has to be read as binary data before the message is built. In Python, that means opening the file in `"rb"` mode and calling `f.read()`. Here the result is saved as `file_bytes` and then placed in the document block, the content item that holds the PDF:

```python
with open("./earth.pdf", "rb") as f:
    file_bytes = f.read()

block = {"document": {"format": "pdf", "name": "earth", "source": {"bytes": file_bytes}}}
```